**Q: Can a Claude Code subagent hand work to other subagents? I assumed only the main chat could delegate.**

It can. A subagent in Claude Code is a specialized assistant that works in its own context window, and by default it may spawn subagents of its own. Nesting goes up to three layers below the main conversation.

This fits a delegated task that itself breaks into parallel subtasks. A typical case is a reviewer subagent that collects several findings and dispatches one verifier subagent for each. Three layers is only the default, and the `CLAUDE_CODE_MAX_SUBAGENT_SPAWN_DEPTH` environment variable changes it.